**Annotated helper: launching an issue-triage session in Python**

The function below creates a Claude Managed Agents session (an agent instance in an environment) and hands it a task. Claude Managed Agents is in beta with the header `managed-agents-2026-04-01`, and most session samples need changes on Amazon Bedrock. The agent in this example reaches an issue tracker through MCP tools that require authentication.

```python
def launch(client, agent, environment, vault, task):
    session = client.beta.sessions.create(
        agent=agent.id,
        environment_id=environment.id,
        vault_ids=[vault.id],
        async_tools={"type": "enabled"},
    )
    client.beta.sessions.events.send(
        session.id,
        events=[
            {
                "type": "user.message",
                "content": [{"type": "text", "text": task}],
            },
        ],
    )
    return session
```

**`vault_ids`.** A vault holds stored OAuth credentials, and the session references it at creation. The helper contains no logic for renewing those tokens, because Anthropic manages the refresh. Other SDKs name the parameter `vaultIds` (Java), `vaultIDs` (PHP), `VaultIds` (C#) or `VaultIDs` (Go).

**`async_tools`.** The value is an object, `{"type": "enabled"}`, supplied when the session is created. With it, the agent can go on working and reply to a teammate's message while a tracker lookup is still running. This comes with a warning: async tools change how the client answers tool calls, so the code that handles those calls must account for them. Java and PHP write `asyncTools`; C# and Go write `AsyncTools`.

**`events.send`.** Its first argument is the session ID, and `events` is a list. The task string is wrapped in a `text` block, which sits in the list that forms the `content` of the `user.message` event.